**Finding your organization ID in an identity token**

An authorization server that wants to know which organization a Claude Tag identity token belongs to can look for the organization ID. You can read your own ID from the console's **Tenant ID for tokens** row, or from the subject prefix (the fixed start of each token's `sub`), where it falls after `/org/` and before `/agent/`. Each token also states the ID by itself, in the claim named `tenant`.